**From a long computed result to a one-line answer**

"So the square root of 1764 is 42." was the whole answer a user received for a square root question in the April 3, 2024 Claude Cookbook recipe, which pairs the Python `anthropic` SDK and `claude-haiku-5-5` with the Wolfram Alpha LLM API. Behind that sentence was much more output: the value 42, a number line image, the principal root and the negative root, and plots. The shortening was done by Claude, which read what the `wolfram_alpha` tool returned and condensed it into plain language for its final response.